`client.messages.count_tokens()` in the Anthropic Python SDK reports a prompt's size before any message is generated. It takes `model` and `messages`, and the count is in the result's `.input_tokens`. The Claude Cookbook calls it ahead of an extended thinking request to Claude Sonnet 5.5. Once that request has returned, the actual figures are in `response.usage.input_tokens` and `response.usage.output_tokens`.

```python
import anthropic

client = anthropic.Anthropic()

def count_tokens(messages):
    result = client.messages.count_tokens(model="claude-sonnet-5-5", messages=messages)
    return result.input_tokens
```